**Q: Does a Claude reply carry some kind of unique ID for the call? I dumped the `Message` fields in Python and nothing obvious jumped out.**

A: Look at `_request_id`. The Anthropic Python SDK puts this property on every response object and fills it from the `request-id` header of the HTTP response.

```python
import anthropic

client = anthropic.Anthropic()
message = client.messages.create(
    model="claude-opus-5-6",
    max_tokens=1024,
    messages=[{"role": "user", "content": "Name three prime numbers."}],
)
print(message._request_id)  # req_018EeWyXxfu5pfWkrYcMdjWG
```

Python developers tend to skip names that start with an underscore, because the convention marks them as internal. This one is an exception: `_request_id` is a public property of the SDK's response objects, prefix and all, so application code can read it directly.